**Decision guide: what to do after reaching a usage limit in Claude Code**

Individual subscribers to Claude Pro, Max, or Ultra have several ways forward when Claude Code, Anthropic's terminal and IDE coding tool, reaches a plan limit. The right one depends on how often it happens and on the plan.

**You hit limits consistently: consider upgrading.**
- On Pro, consider Max if you need more capacity for larger repositories.
- On Max, consider Ultra.
- On Ultra, choose among the three options below.

**You want to keep working on your current plan: enable usage credits.** Usage credits let you continue using Claude with your plan after a limit is reached. The limits they cover differ by plan:
- On Pro, they apply after the five-hour session limit or the weekly limit.
- On Max, they apply after the five-hour session limit, the general weekly limit, or the separate weekly limit for Fable.
- On Ultra, they apply after the general weekly limit or the separate weekly limit for Fable.

**You have an intensive coding sprint ahead: use the Claude Console.** Pro, Max, and Ultra subscribers can all switch to a Claude Console account and purchase API usage credits for that kind of work.

**The work can pause: wait.** On any of the three plans, you can wait until the usage limits reset.

One resource does not help here. Max and Ultra plans include monthly API credits, but those credits can't be used in Claude Code or in the Claude apps, and they can't be used for usage credits either.